After retiring a dozen tools from a fitness studio's class-booking assistant, a developer goes looking for a way to delete the old definitions from Anthropic's side. The assumption is that the catalog Claude looks through was saved on the first call.

There is nothing to delete. The tool search tool is a server-side tool run by Anthropic. The tool definitions in a request are searched in memory per call, and nothing is stored after the response. Each request to `/v1/messages` carries its own `tools` array, including every deferred definition (`defer_loading: true`), so new conversations simply omit the retired tools. An ongoing conversation should keep sending the same `tools` array.

For data handling, tool search on `/v1/messages` is eligible for zero data retention, with restrictions that apply to Covered Models. It is not HIPAA eligible.